Title, non-infringement, merchantability, and fitness for a particular purpose are four named warranties or conditions that a contributor to Anthropic's k12-teacher-skills repository does not give. The list is not exhaustive: submitted original work is provided "AS IS," without express or implied warranties or conditions of any kind. Two exceptions apply, namely where applicable law requires otherwise and where something else has been agreed to in writing. The provision is part of Section 6 (Support and Warranties) of the project's Individual Contributor License Agreement v2.2.